Curious about what changed on disk, a developer of a tabletop-campaign note organizer signs in to the `ant` CLI under a brand-new profile and looks for new files.

```bash
ant auth login --profile work
```

The place to look is `$ANTHROPIC_CONFIG_DIR`, where the CLI stores sign-in data. Its default location depends on the operating system, so his path may not match a teammate's.

A profile is the name that a sign-in is stored under, and the files carry that name. Signing in writes credentials to `credentials/<profile>.json`. A profile's first sign-in also creates `configs/<profile>.json`. After this command he therefore has `credentials/work.json` and `configs/work.json`. A second sign-in under `work` writes the credentials file again. Naming the profile with `--profile` also made `work` the active profile.